# How the Claude Code CLI and the Claude Desktop Code tab relate

Claude Code comes as a terminal program, the CLI, and as the **Code** tab of the Claude Desktop app. These are two interfaces to one underlying engine. Desktop adds a graphical interface, and both can run at the same time on the same machine and the same project.

In local sessions, the two read the same configuration files, so an existing CLI setup carries over:

- The project's `CLAUDE.md` and `CLAUDE.local.md` files
- MCP servers configured in `~/.claude.json` or `.mcp.json`
- Hooks and skills defined in settings
- Settings in `~/.claude.json` and `~/.claude/settings.json`

Permission rules, allowed tools, and other entries in `settings.json` apply to Desktop sessions, although some keys behave differently in the Code tab.

Project memory is shared through the CLAUDE.md files. Auto memory notes are also available in both interfaces by default, provided that you work in the same repository or folder on your computer. Windows has an exception: notes from a WSL session usually stay separate from notes saved outside WSL.

The interfaces differ in the kind of work they suit. Desktop is interactive only, so the CLI flags `--print` and `--output-format` have no Desktop counterpart. The flags `--allowedTools` and `--disallowedTools` have no per-session equivalent there either, and the permission rules in settings files still apply.

Choose Desktop to manage parallel sessions in one window, arrange panes side by side, or review changes visually. Choose the CLI for scripting, for automation, or when you prefer a terminal workflow.